**Could someone paste the steps from prompt string to parsed verdict for Claude content moderation with the Python SDK?**

Three statements cover it in Anthropic's examples: send the request, pick out the text block, and parse it. Here `assessment_prompt` is the string holding the message, your unsafe categories and the requested JSON format.

```python
client = anthropic.Anthropic()

response = client.messages.create(
    model="claude-haiku-4-5-20251001",
    max_tokens=200,
    messages=[{"role": "user", "content": assessment_prompt}],
)
text_block = next(block for block in response.content if block.type == "text")
assessment = json.loads(text_block.text)
```

The Haiku model `claude-haiku-4-5-20251001` is used for lower costs, and the reply is capped at 200 tokens. The whole prompt travels as one user message. The `next(...)` line finds the first content block whose type is `"text"`, and `json.loads` turns that block's text into the `assessment` dictionary that you read fields from.